**Q: Am I right that the Zoom plugin's guide sees Claude as useful for more than writing first drafts?**

Yes. Drafting is one of five tasks that the contribution guide for the Zoom plugin in anthropics/knowledge-work-plugins lists as things Claude can help contributors with. According to the guide, Claude can assist with research by searching docs, forums and GitHub for information. It can draft initial skill content following templates, and it can generate working code snippets for examples. The guide also lists cross-referencing, meaning checking consistency across skills, and formatting, meaning ensuring that the markdown is correct. The same guide tells contributors to always cross-check AI-generated content with official sources.